How you retry a failed backup test in self-hosted Claude Managed Agents depends on where you deploy. On either platform, fix whatever caused the error first. A Kubernetes operator then has three actions: run `DROP DATABASE <database>_restored;`, create the test database again, and repeat the load. A Docker Compose operator has one action, which is to rerun the create-and-load command unchanged. The Compose retry is shorter because that command starts by removing a leftover test database with `DROP DATABASE IF EXISTS ${POSTGRES_DB}_restored`.